`custom-connector` is the skill in Anthropic's Claude for Manufacturing plugin for systems beyond its four connectors. Saying "connect our CMMS" or naming a system triggers it; it works out the best available path and writes the setup steps or the export specification for the plant's IT team. Until connected, a CMMS (maintenance management system), MES (manufacturing execution system), historian, quality system, planning tool, or different ERP or CAD reaches the plugin as a scheduled export into a folder. Limble, for example, publishes its own MCP server.